Under five months: that is how long Morgan Stanley, working with Anthropic, took to develop an AI agent for investigating breaks, the finance term for differences between records. The agent supports controllers, whose job at each monthly close includes finding out why records disagree across systems. Anthropic's December 18, 2026 account names the model behind it as Claude Sonnet 4.6.